**Checking an agent's version, timestamps and archive status in Terraform**

A Claude Managed Agents agent begins at version 1, and the number goes up when the agent is modified; Terraform reports it as `version`. Whether the agent has been archived shows in `archived_at`, which is null for an unarchived agent. The RFC 3339 timestamps `created_at` and `updated_at` and the resource's `id` are available too. None of these five can be set in configuration, since they are the read-only attributes of `anthropic_beta_agent` in the Anthropic Terraform provider.